Spend limits and rate limits on the Claude API differ in both what they measure and the period they cover. A spend limit measures cost, and its period is a month: it is the maximum monthly cost for API usage. Rate limits measure volume, and their period is a minute: they cap requests per minute (RPM) and tokens per minute (TPM). Each usage tier includes both kinds.